**Changing the command that runs a plugin skill in Claude Code**

A user who types `/my-plugin:review` is running the skill stored at `skills/review/SKILL.md` in the plugin `my-plugin`, because Claude Code joins the plugin name and the skill's directory name with a colon. An author who wants a different word after the colon can get it without renaming the directory, although the plugin prefix stays in the command either way. The setting that swaps that final segment is the `name` field in the `SKILL.md` frontmatter.